A policy director at a trade association for food producers learns that an agency has proposed a rule and is accepting public input. He needs to know when the window closes, and his board has to decide whether the association will submit anything.

In the Regulatory Legal plugin for Claude, the `comments` skill handles this. It reviews open NPRM comment periods, logs decisions and tracks deadlines. An NPRM is a notice of proposed rulemaking. The skill is used when an NPRM has a comment window open and the user needs to surface deadlines or decide whether to file. He runs it with this command:

```
/regulatory-legal:comments
```

He can use it first to see the deadline and weigh whether to file, and then to log the decision once the board has made it.